**Q: Steps to move from the old QuickBooks connector to the new plugin in Claude?**

Add the Intuit QuickBooks plugin from Plugins in Claude, then connect your Intuit account. Those two steps make the switch. The Claude changelog of December 7, 2026 advises two follow-up steps once you have switched: move your automations and skills over to the plugin, and disconnect the older Intuit QuickBooks connector. The older connector stops working in January 2027, so that is the time limit for anything that still depends on it.